Among the products shown on claude.com/download, the page where Anthropic offers Claude for desktop and mobile, one is characterized as an AI agent that is proactive and meant for work. The product given that description by Anthropic is named Claude Duet.